Deciding whether an issue counts as resolved, checking the outcome when a sprint completes, and computing report figures all depend on status categories in the workflow that the Canopy build plan lays out. A category groups statuses under To Do, In Progress or Done. Resolution means being in the Done category, which is also the one examined at sprint completion, while reports calculate from the categories in general. These rules for the Canopy project management app appear in `prompts/canopy/BUILD_PLAN.md` of the archived riv2025-long-horizon-coding-agent-demo repository from Anthropic.